The dcf-model skill in Anthropic's financial-services GitHub repository states when it should be used. It applies when users need to value a company with Discounted Cash Flow (DCF) methodology, when they request intrinsic value analysis, or when they ask for detailed financial modeling with growth projections and terminal value calculations. For data sourcing, its default is to use all of the information the user provides together with the MCP (Model Context Protocol) servers that are available.